**Q: Our company is being moved off Standard and Premium seats in Claude Enterprise. I've got months of chats and several projects in there. Am I going to lose them?**

No. The migration from Standard and Premium seats to the single Claude Enterprise seat preserves all data: conversations, projects, memories and uploaded files. Seats convert in place, and your company keeps the same organization with the same UUID, so no new org is created.

Do expect a disruption during the transition. You may be unable to access Claude while Anthropic migrates the organization to the new consumption model. Once the migration is complete, log out and log back in, which refreshes the experience and keeps legacy settings from staying cached.